**Decision Guide: How Much Should Claude See of Your VS Code Terminal and Tabs?**

Anthropic's Claude changelog entry of December 13, 2026, "Ask about your VS Code terminal," let users of the Claude VS Code extension ask about a failed build without pasting terminal output into the prompt. Claude answers by performing a lookup, meaning it reads the user's recent terminal commands or checks the open tabs. The cases below match common preferences to the controls available.

**You want quick answers with few interruptions.** Stay in Auto, the default mode, and type a question like "why did my build fail?" in the chat panel without copying the error. In Auto, as in Plan and Bypass permissions, Claude might not ask before it looks something up.

**You want to be asked first and can change modes.** Manual mode and Accept edits mode both have Claude request permission before a lookup.

**You want to be asked first but keep your current mode.** Set a permission rule. Rules can require your approval before each lookup in any mode, so this works in Auto, Plan or Bypass permissions too.

**You want Claude to see one kind of information and not the other.** Permission rules can turn off access to recent terminal commands alone, or to open tabs alone.

**You want neither lookup.** Use permission rules to turn off access to both recent terminal commands and open tabs.